Novelists using a manuscript-editing tool stay in one enormous conversation, stop for the night, and sometimes rewrite a message far into the thread. The developer wants the API to say what broke caching in both situations.

Cache diagnostics on the Claude Messages API compares a request with the one named in `previous_message_id`, and it has a limit for each case.

The first limit is time. The stored fingerprint used for that lookup expires after a short period, and a missing fingerprint gives `previous_message_not_found`. Run comparisons between closely spaced requests, for example by reproducing the problem with two quick consecutive turns.

The second limit is depth. In a very long conversation whose only change lies deep in the message list, the response might report `unavailable` instead of a precise location. The request is still processed normally. Keeping the history append-only avoids this kind of change.